**A finished release is not yet a rollout**

Uploading a first build, checking its scan and serving it can all succeed while no member is able to use the plugin. In the Plugins API for Claude Enterprise organizations, serving picks the version and grants no access. Access comes from installation settings, and a plugin created with `POST /v1/organizations/plugins` starts by inheriting whatever its marketplace has as a default. In a marketplace where nobody has set one, that default is `not_available`.